Someone who needs to evaluate prompts written for Claude can learn the steps on Claude Academy: what a typical eval workflow looks like, how to generate test datasets and how to run the eval, which is short for evaluation. Two approaches to grading each get a lesson of their own, one model based and the other code based. These lessons belong to the "Prompt evaluation" section of the course "Claude with Google Cloud's Vertex AI".